# Troubleshooting: "auto_install" plugins don't install in Claude Desktop on 3P

**Symptom.** A git plugin marketplace entry in `allowedPluginMarketplaces` sets `installationPreference` to `"auto_install"` or `"required"`, yet users still have to install each plugin by hand.

**Likely cause.** The marketplace needs a pin and has none, so Claude Desktop handles it as `"available"`. For git, a pin means a full commit SHA in `ref`.

**Check the host and credential.** A git repository on a public host needs the pin if the repository is public or the entry carries no credential. The public code hosts are `github.com`, `gitlab.com`, `bitbucket.org`, `dev.azure.com`, `visualstudio.com`, `codeberg.org`, `sr.ht`, `gitea.com`, `gitee.com`, and `huggingface.co`, along with their subdomains. A `url` marketplace on a public host needs its own pin, `manifestSha256`.

**Check Anthropic's marketplaces.** Four `github` repositories install without a pin when `ref` is omitted: `anthropics/knowledge-work-plugins`, `anthropics/financial-services`, `anthropics/claude-for-legal`, and `anthropics/life-sciences`. Devices then track the newest version that Anthropic publishes. A branch or tag in `ref` cancels the exemption, and the entry then needs a full commit SHA. `anthropics/claude-plugins-official` needs one in every case.

**Check the Sync automatically switch.** In the in-app configuration window of Claude Desktop 20.24353.0 or later, turning this switch on deletes the pin, which halts automatic installs for a marketplace that requires one.

**Fix.** Turn **Sync automatically** off, which sets `ref` to the newest commit and starts automatic installs, or write the SHA yourself:

```json
{
  "source": "github",
  "repo": "acme-corp/claude-plugins",
  "ref": "a1b2c3d4e5f6a7b8c9d0e1f2a3b4c5d6e7f8a9b0",
  "installationPreference": "auto_install"
}
```